An IT administrator, Ravi, has rolled out company laptops whose managed settings route Claude Code sign-in through a Cloud gateway. Developers soon send him screenshots of sign-in failures, and he wants to recognize which ones come from that arrangement.

Claude Code's Cloud gateway sign-in errors include these messages:

```
Not signed in to the Cloud gateway — run /login.
Administrator policy requires a Cloud gateway sign-in on this machine
Managed settings on this machine configure a Cloud gateway sign-in; run interactive /login to authenticate.
```

The first tells the developer to run `/login`. The second says that administrator policy makes the gateway sign-in a requirement on that machine. The third says that managed settings configure the gateway sign-in and asks specifically for the interactive `/login` command. Ravi can point developers to `/login` when they see the first or third message.